**Briefing: who is responsible for what when using FullEnrich in Claude**

FullEnrich is a Claude marketplace plugin for finding and enriching business contacts. Its listing assigns some tasks to the customer and others to FullEnrich.

**Left to the customer**

- *Purpose and legal basis.* Waterfall Enrichment is the service that looks up contact details through third-party providers. For these lookups, the customer decides the purpose and the appropriate legal basis.
- *Lawful use.* Customers remain responsible for their own lawful use of results from Search and Reverse Email Lookup.
- *Review before spending.* No separate pre-spend confirmation gate is enforced by the plugin's Model Context Protocol (MCP) tools. The listing tells users to "review the scope and requested fields with your assistant before execution."

**Taken on by FullEnrich, by its own account**

- *Processing on instruction.* FullEnrich carries out Waterfall Enrichment lookups on the customer's instructions under its Data Processing Agreement (DPA), available at https://fullenrich.com/data-processing-agreement.
- *CCPA commitments.* Section 3 of the DPA sets out the California Consumer Privacy Act commitments that apply to Waterfall Enrichment.
- *Opt-out and deletion requests.* FullEnrich says it handles these directly and removes the personal data it holds when asked to delete it.

**Open to any individual**

A person can ask for opt-out or deletion by writing to support@fullenrich.com or by using the Do Not Sell My Information page at https://fullenrich.com/optout. Making the request requires no FullEnrich customer account.